A web application that runs locally and is reached through `localhost` counts as a native application when it registers as an MCP (Model Context Protocol) client through Dynamic Client Registration, deprecated since protocol version `2026-07-28`. It belongs with CLI tools, mobile apps and desktop applications, all of which SHOULD send `application_type: "native"`. A browser-based application that is remote and served from a non-local host falls in the other category and SHOULD send `application_type: "web"`.